A more seamless and engaging experience comes from a model that can start responding sooner. For an application built on Claude or another language model, how soon that happens can be shaped by the size of the model, the capabilities of the hardware, conditions on the network, and how complex the prompt is. The measurement these factors can move is time to first token (TTFT), and a smaller figure signals an earlier start to the output.